Race timing data from each weekend's 10K lands in an S3 bucket as a CSV, and a Python backend should start an agent that writes up the results. The developer wants to say which file to use at the moment the job is created.

Claude Managed Agents (beta) lets the Python SDK's session-creation call carry that path in `metadata`:

```python
session = client.beta.sessions.create(
    agent=agent.id,
    environment_id=environment.id,
    metadata={"input_file": "s3://my-bucket/data.csv"},
)
```

The session now carries the S3 path as a file reference, and only as a reference. In a self-hosted sandbox, one launched on the developer's own infrastructure, Anthropic doesn't mount the file. The launch code, a spawn script or `--on-work` handler, still has to retrieve the session with `GET /v1/sessions/{session_id}`, read `metadata`, and stage the CSV into the working directory before any tool runs.